To chart each person's daily consumption, a data analyst has been sending one request per day, because the date fields on every row came back empty. The legacy per-user report for Claude Enterprise, `GET /v1/organizations/analytics/user_usage_report` (scope `read:analytics`), can split time itself. A row's `starting_at` and `ending_at` are null unless `bucket_width` is set. Without it, each row aggregates the requested range, with both ends rounded down to the hour.

```bash
curl -G https://api.anthropic.com/v1/organizations/analytics/user_usage_report \
    -H "Authorization: Bearer $ANTHROPIC_API_KEY" \
    -d 'starting_at=2026-09-01T00:00:00Z' \
    -d 'ending_at=2026-09-08T00:00:00Z' \
    -d 'bucket_width=1d'
```

Each row now carries RFC 3339 timestamps for its UTC time bucket. `starting_at` is inclusive, and `ending_at` is exclusive and equals `starting_at` plus one `bucket_width`. The `ending_at` query parameter is required whenever `bucket_width` is set. A new integration belongs on `GET /v1/organizations/analytics/usage`.